Media state that gets stuck in a Zoom Video SDK app on Windows suggests either that listeners have a binding or ordering issue, or that there is a permission or device problem. An app that turns inconsistent after an update suggests something else: mismatched versions of the wrapper and the native SDK. Both pairings of symptom and cause appear in the Fast Decision Tree of the Video SDK Windows runbook, which belongs to the partner-built Zoom plugin in Anthropic's anthropics/knowledge-work-plugins repository.